**No scripting on our team, we only use the Claude Console. How do we make one workspace send its Sealed Safety Data to our own bucket?**

After the bucket passes its test, open that workspace's **Data retention** page, select the **Enterprise Frontier Safeguards** card, choose your bucket under **Sealed Safety Data storage**, and save. Repeat this for every workspace that should use the bucket. The same setting is `inference_data_privacy.safeguards_storage` in the Admin API.

The change doesn't take effect right away, so make it before the workspace carries traffic that you need stored in your bucket. Also check which Anthropic organization you're in, since selecting the bucket ties it to that organization and the tie should be treated as permanent. Enterprise Frontier Safeguards is in beta.